Dmitri builds a Claude Code plugin for a team with a mix of laptops, some of them running Windows. Everything works on his own machine, so he is surprised when the pre-release check objects to a file name.

`claude plugin validate` warns about paths whose meaning depends on the machine. Its output contains one of these phrases:

```text
differ only by letter case or Unicode form
Windows can open this path as another file
```

Either phrase means the path can open a different file depending on the operating system, so testing on one system doesn't settle what his teammates will load. The message itself says what has to change. Dmitri should change the name or path as it directs, then run `claude plugin validate <path>` again and continue until it prints no errors.